Claude Desktop for Linux, in beta as of Anthropic's June 30, 2026 announcement, installs in two steps on Ubuntu and Debian. The user first adds Anthropic's apt repository, a package source for the system's apt package manager, and then runs:

```
sudo apt install claude-desktop
```

The package name is `claude-desktop`, and the installed app contains chat, Claude Cowork, and Claude Code.